Where the affected people are matters for an AI use case, and the company's own location does not answer that. Claude is therefore instructed to ask which jurisdictions are involved and whether employees, customers, the general public or specific groups are affected. With those answers, it tests the proposal against all regimes in the practice profile's `## Regulatory footprint`, going beyond the primary regime, and flags conflicts among them. This jurisdictional scope check is part of the use-case-triage skill in the ai-governance-legal plugin of Anthropic's claude-for-legal repository.